The week-over-week movers step of `daily-production-report`, a skill in Anthropic's Claude for Manufacturing plugin, compares four metrics: output against plan, OEE by component (availability, performance and quality), downtime minutes and scrap dollars. Each mover names the metric, last week's value, this week's value and the change. When there is no earlier day to compare against, the skill tells Claude to skip the movers altogether rather than show an empty comparison.